Whether a formative math check is delivered as Claude slides or as `.html` files, the same content rules hold in Anthropic's `k12-check-for-understanding` skill: which items appear, their exact wording and order, what a figure's description is allowed to say, which sections the teacher guide has, and no provenance. File names, styles and HTML templates are different, because they are meant only for the file path. Both the shared content rules and the file-only rules come from `references/output.md`.